**Q: Am I right that binder-gauntlet doesn't lean much on MD? And what physics does it report?**

You are right. In check A10 (pose persistence) of the binder-gauntlet skill, from Anthropic's anthropics/life-sciences repository, short molecular dynamics (MD) is optional and serves as a red-flag screen only. The skill's authors say they know of no published evidence that MD raises hit rates beyond A1-type filters, meaning independent re-prediction with pose agreement. A10 reports interface-contact persistence and pose RMSD spread across seeds, predictors and any MD that was run.

Check A11 supplies "physics-lite" interface metrics: buried SASA (solvent-accessible surface area), shape complementarity, interface H-bonds/salt bridges, buried unsatisfied polar atoms and interface hydrophobic fraction. These are labelled uncalibrated if neither Rosetta nor FoldX is used.